**Q: Wouldn't it be easier for my MCP client to request every permission it can think of up front, so nothing fails later?**

The Model Context Protocol (MCP) authorization specification (version 2026-07-28, HTTP-based transports) advises against that. MCP clients SHOULD follow the principle of least privilege, which means requesting only the scopes necessary for their intended operations. A scope is an OAuth permission such as `files:read`. For the first authorization, the client SHOULD use the `scope` parameter from the `WWW-Authenticate` header of the server's 401 response when one is provided. Permissions that turn out to be needed later are requested incrementally through the step-up authorization flow, in which the client re-authorizes with the challenged scopes alongside those already granted.